Swapping a few words in one sentence of a system prompt seldom moves an eval's score enough to be told apart from chance. Someone hill-climbing a Claude-powered app gets a more measurable round by finding what produces the failing behavior. If a passage of the prompt causes it, that passage gets rewritten. If the app lacks a rule or a capability, the missing piece gets added. This approach is called fixing the behavior at its root.